Dmitri maintains the website of a public library and has a Python function that lists staff by branch. He wants Claude to be able to request it but doesn't know how to describe it.

He needs a tool definition for the Claude Messages API. In the Claude Cookbook tutorial on Programmatic Tool Calling (November 24, 2025, Python, `claude-sonnet-4-6`), each definition has four parts: a `name`, a `description`, an `input_schema` and an `input_examples` list. The schema is an object schema with `"type": "object"`, `properties` and a `required` list.

```python
tools = [{
    "name": "get_branch_staff",
    "description": "Returns staff members for a library branch.",
    "input_schema": {
        "type": "object",
        "properties": {
            "branch": {"type": "string", "description": "The branch name."}
        },
        "required": ["branch"],
    },
    "input_examples": [{"branch": "central"}],
}]
```

The tutorial passes its list as `tools=tools` to `client.beta.messages.create` with `betas=["advanced-tool-use-2025-11-20"]`.